In a group chat, many messages pass between people and are not meant for an assistant. Keeping Claude quiet until it is addressed is the purpose of configurable mention patterns: the user sets what counts as a mention, and Claude answers only then. This is how group chats are supported in the iMessage plugin for Claude Code, the macOS channel listed in the Claude plugin marketplace.